People using a home-repair helper read Claude's instruction, go off to loosen a valve, and return some minutes later. The first reply after each break is billed as though nothing had been stored.

The prompt cache lasts 5 minutes by default, and a miss bills the whole prefix at the write price. When a person waits between turns, the duration is picked by counting gaps between consecutive requests. The 1-hour duration fits once about 1 gap in 20 falls between 5 minutes and an hour and few run over an hour. It costs 2x the input price to write, against 1.25x.

If about 60% or more of pauses over 5 minutes also pass an hour, the default stays. On Claude Fable 5.2, Claude Fable 5.1, Claude Opus 5.5 and Claude Sonnet 5.5, keeping the 5-minute cache warm with extra requests can cost less. Choose when the conversation starts.